`Anthropic.Models.Beta.Vaults` is the namespace in the Anthropic C# SDK that contains the types for `client.Beta.Vaults`. It is one case of a rule that covers the Managed Agents beta resources: a type is declared in the namespace named after its resource. Agents, environments and sessions follow the same pattern.

```csharp
using Anthropic.Models.Beta.Agents;        // client.Beta.Agents
using Anthropic.Models.Beta.Environments;  // client.Beta.Environments
using Anthropic.Models.Beta.Sessions;      // client.Beta.Sessions
using Anthropic.Models.Beta.Vaults;        // client.Beta.Vaults
```